At a small game studio, a C# tool uses Claude Opus 5.6 in two ways: an agent rewrites enemy-behavior scripts, and a separate job at `max` effort analyzes level balance. Both sometimes stop before finishing a long turn, although the visible text is short.

The output limit is the likely cause. Thinking on Claude Opus 5.6 counts toward `max_tokens`, which is spelled `MaxTokens` in C# and Go and `maxTokens` in Java and PHP. A low limit can therefore cut off a long turn.

The recommended starting values are:

- 128,000 for agentic coding, such as the script-rewriting agent
- 64,000 for other work at `xhigh` or `max` effort, such as the balance analysis

At those limits, stream the response. The studio raises `MaxTokens` for each job and switches both requests to streaming.